An author adding a new run-by-name action to a Claude Code plugin should write it as a skill, a `SKILL.md` file in its own directory that can hold supporting files too. Existing single Markdown files that users invoke by name, for example as `/my-plugin:about`, can stay where they are. These files use the same frontmatter a skill uses and belong to the older format, called commands, which lives in the plugin's `commands/` folder.